**Q: I asked an MCP server for progress updates on a slow call and got nothing back. Is the server broken?**

Not necessarily. In the Model Context Protocol (MCP) 2026-07-28 schema, setting `progressToken` in a request's `_meta` is how the caller asks for out-of-band progress notifications, which arrive as `notifications/progress`. It is a request, not a guarantee: the receiver has no obligation to send those notifications, so silence is permitted behavior and your client shouldn't depend on getting them.

When notifications do come, the token you supplied is attached to them, which lets you associate each one with the original request. The token is opaque and may be a string or a number. Check that the key is spelled plainly as `progressToken`, without the `io.modelcontextprotocol/` prefix that the other request metadata keys use.